`claude doctor`, a Claude Code command, was extended in version 2.1.353. It gained a Claude in Chrome section that shows when an organization's policy disables Claude in Chrome and names the policy key. On macOS and Linux it also gained two warnings: one for Windows-style sandbox paths in the user's own settings, and one for a managed `sandbox.enabled: false` that turns off the user's own sandbox setting.

```bash
claude doctor
```